An agent that built a feature shouldn't grade its own work, according to the README of anthropics/cwc-long-running-agents. The repo hands grading to a second agent whose context window never saw the build and which lacks Write/Edit tools. Running it is up to the developer, since it is invoked rather than hook-enforced. Agent SDK users are pointed to the claude-cookbooks notebook `evaluator_optimizer.ipynb` as the counterpart. This grader is the subagent `agents/evaluator.md`, which the repo calls the fresh-context evaluator.